"Meeting + Webhooks + OAuth Refresh Orchestration" is a reference guide inside the Zoom plugin, a partner-built Claude plugin for planning, building and debugging Zoom integrations that lives in the anthropics/knowledge-work-plugins GitHub repository. The guide implements one solution covering three jobs at the same time: creating a Zoom meeting, processing the webhook updates that Zoom sends, and refreshing OAuth tokens safely. Its file is `partner-built/zoom-plugin/skills/general/references/meeting-webhooks-oauth-refresh-orchestration.md`.